A paralegal at a small firm uses Claude for drafting and wonders whether it can also reach court records without her leaving the conversation. While browsing the Claude marketplace she finds Bloomberg Law, a plugin whose tagline reads "Legal intelligence powered by Bloomberg AI." The plugin connects Claude to Bloomberg Law MCP, the service through which Claude gets access to Bloomberg Law's collection of federal and state court dockets.

To set it up, she opens the Bloomberg Law listing in the Claude marketplace and selects "Add to Claude," a link that opens in a new tab. The listing names the tools that come with the connection, among them BLAW__docket_search for searching dockets.